**Q: Reconnect fails with "invalid token" partway through long Zoom meetings. How long can the token last, and how should the bot handle expiry?**

According to the Zoom plugin's Meeting SDK Bot (Linux) guide in anthropics/knowledge-work-plugins, this symptom means the OBF token, which lets the bot join "on behalf of" a user, expired during the meeting. You can request longer-lived tokens, up to a maximum TTL of 7200 seconds (2 hours).

The guide's first fix is to fetch a fresh OBF token in `attemptRejoin()` before rejoining. Its sample code marks the spot and leaves the REST call as a TODO:

```cpp
if (isOBFTokenExpired()) {
    cout << "[RECONNECT] OBF token expired, fetching new one..." << endl;
    // TODO: Call REST API to get fresh OBF token
}
```

The bot should also track expiration by monitoring `expire_in` from the API response.